When the intervention metadata gives `intervention_type` as "device", and only then, Anthropic's Clinical Trial Protocol skill (anthropics/healthcare on GitHub) has Claude classify the device first and choose a regulatory pathway second. Classification is numbered Step 2A.1 and the pathway decision is numbered Step 2A.2. These two steps begin the branch called Device-Specific Regulatory Research, which is skipped for any other intervention type.